Eight engineers rotate through on-call at an online education company, and their outage write-ups come in eight styles. One ranks severity differently, another names individuals, and each review meeting opens with a debate over who will write things up. Only Grace, who tuned her setup in Claude Cowork, produces the format the team agreed on.

Grace can share her customized `/incident-response` skill with her teammates. The skill comes from the Engineering plugin, and after her edits it carries the team's postmortem template, its severity definitions, and its blameless-language rules, which keep the wording on what the system did. Once it is shared, every on-call engineer writes the postmortem the same way. The review meeting can then start at "is this right" instead of "who's writing this up."